Pixel-matching macros keep a print shop's layout program running overnight, and they break whenever a dialog opens in a slightly different spot. The shop's developer wants something that looks at the screen and decides where to click.

The computer use tool on Claude Platform does this. It gives Claude screenshot capabilities along with mouse and keyboard control, so Claude can interact with a desktop environment autonomously. It is an Anthropic-defined client toolset: Anthropic defines the tools, and the developer's application runs each call in an environment that the developer controls. The toolset is declared in the `tools` array of a Messages API request:

```json
{"type": "computer_toolset_20260801"}
```

The toolset isn't currently available in Claude Managed Agents, so the print shop shouldn't plan the job there. Some models, such as Claude Opus 4.7, support computer use only through the earlier `computer_20251124` version.